After adding a calendar connection to an ongoing conversation, the developer of an event-planning assistant finds that the agent has lost every tool it had before. She sent only the new entry, expecting it to be merged with the old ones.

Claude Managed Agents (beta) doesn't merge these arrays. An update to a session's `tools` or `mcp_servers` is a full replacement: the array in the request becomes the new value, so entries left out are gone from the session.

To keep what is already configured, she follows three steps:

1. `GET` the session to read its current arrays.
2. Modify the array, appending the calendar entry to the existing ones.
3. `POST` the complete array back.

The update requires an `idle` session with no open workflow run. Because such changes are session-local, her mistake did not alter the underlying agent's tool list.